To be deployed for real-time support, a chatbot built on Claude needs its code reachable as an HTTP service. Nothing elaborate is called for: a simple API wrapper around the existing function does the job, and a web interface is built afterwards. Developers wondering what to write that wrapper with have two example frameworks to look at, Flask and FastAPI, either of which can expose the code over HTTP.